A vendor whose customers (end customers) have applied to Anthropic for zero data retention (ZDR) might try to see every outcome at once by listing user profiles on the Claude API. That approach fails, because listed profiles come back without the approval status. The outcome of an application is visible only when one customer's profile is fetched individually, so the vendor needs each profile's ID and one retrieve call per end customer.